The lack of an official Anthropic SDK for a language does not block access to the Claude API. A JSON body delivered over HTTP to `https://api.anthropic.com/v1/messages`, along with the required headers, is a valid way to call it. The same approach serves anyone who specifically wants to work with the raw requests. On the command line, the usual tool for this kind of direct call is cURL.